# Code Review: An `iss` Check in a Python MCP Client

This plain Python function, which uses no SDK, belongs to a Model Context Protocol (MCP) client that implements HTTP authorization under specification version 2026-07-28. It handles the authorization response, whose `iss` parameter names the issuer. `params` holds values already decoded from `application/x-www-form-urlencoded`, and `record` is the client's per-request record.

```python
def check(params, record, advertised):
    if "error" in params:
        show(params.get("error_description"))
        return False
    if advertised and "iss" in params:
        return params["iss"].lower().rstrip("/") == record["issuer"]
    return not advertised
```

**Comment 1: the error branch runs too early.** Validation covers error responses too. On an issuer mismatch the client MUST NOT display or act on `error`, `error_description`, or `error_uri`.

**Comment 2: remove the normalization.** After decoding, clients MUST NOT apply scheme or host case folding, default-port elision, trailing-slash normalization, or percent-encoding normalization before comparing. Both `.lower()` and `.rstrip("/")` break this rule.

**Comment 3: compare whenever `iss` is present.** Simple string comparison (RFC 3986 Section 6.2.1) applies whether `authorization_response_iss_parameter_supported` is `true`, `false`, or absent. This is RFC 9207's local-policy provision, and it accommodates servers that emit `iss` before their metadata says so.

**Comment 4: confirm the origin of `record["issuer"]`.** It MUST be captured before redirecting the user-agent, from the selected authorization server's validated metadata document, and kept with the PKCE code verifier and any `state`. An unvalidated origin makes the check worthless.

The revised function runs before any error handling:

```python
def issuer_ok(params, record, advertised):
    if "iss" in params:
        return params["iss"] == record["issuer"]
    return not advertised
```

Here `advertised` is true only when the metadata field is `true`.